The `url` field in a Connector Request Block's `directory_connector` object holds only the origin of the connector server's URL, in the form scheme://host[:port], and never its path or query. It is null when the listing has no fixed URL, meaning it has none or one is chosen at enable time, and also once the connector is delisted. This applies to the beta Connectors API for Claude Enterprise organizations.